**Q: Our gateway exposes Claude Sonnet 5.5 under an alias. If I put the alias in `model` for anthropics/commerce-agents, the runtime will work out that it's a 5.5 model, won't it?**

It won't. The runtimes read the Claude version out of the model string, and a `model` value that holds no Claude id counts as an earlier model. A gateway alias and a Bedrock profile ARN are both examples of such values. When a later model sits behind the alias or ARN, set `underlying_model` in the config to the id behind it, such as `claude-sonnet-5-5`. The merchant config's `analysis_model`, which the merchant's analysis delegate runs on, is handled separately: it is read from its own id.